Marcus supports procurement at a university press. Some supplier paperwork sits in Google Drive and some in Microsoft 365, and he has been copying passages from both into a chat by hand. He would like Claude to work with those systems itself, but he wants to stay in charge of what it can reach.

Connectors are the fit here. For a vendor risk review in Claude Cowork, Marcus adds a connector for each tool that he wants Claude to use: one for Google Drive and one for Microsoft 365, each through its Connect option. Claude is more powerful when it works directly with his systems, and Marcus controls the permissions and access. A third connector, Ironclad, is optional and matters only if executed contracts live there.